While writing one log parser for several kinds of Claude Code records, Hana wonders whether she needs separate logic to identify, date, and sort each kind. Her first draft sorts by the time her collector received each record.

Four of Claude Code's OpenTelemetry events, `hook_plugin_metrics`, `compaction`, `subagent_completed`, and `feedback_survey`, share a common set of fields. Each carries all of Claude Code's standard telemetry attributes plus these three:

- `event.name` holds the event's name, such as `"compaction"` for `claude_code.compaction`.
- `event.timestamp` is an ISO 8601 timestamp.
- `event.sequence` is a counter for ordering events.

Hana can branch on `event.name`, parse `event.timestamp` with a single routine, and order records with `event.sequence`. The counter is per process, so it orders events that came from the same Claude Code process and is not a fleet-wide sequence.